**A teammate told me "message threads" is just another name for the session threads in Claude Managed Agents. True?**

It isn't. The names are similar, but they are two separate features. Session threads belong to Claude Managed Agents. Message threads belong to the Messages API, where they are in beta.

A message thread is a short-lived, server-side copy of a conversation. You turn it on by adding the `thread` parameter and the `message-threads-2026-08-12` beta header to a Messages request, and later turns then send only the new messages plus the previous response's `id`. If your code calls the Messages API directly and you want smaller requests in a long conversation, message threads are the one you are looking for.